**Q: I've filed plenty of tickets in my time, and every team draws these lines differently. How does the TRES plugin's feedback skill separate bugs, features, improvements and data problems?**

The `tres-request-skill-update` skill in the TRES Finance plugin for Claude Code defines each one. A bug report means something is broken, erroring or producing wrong results. A feature request is for a new capability that doesn't exist yet. An improvement applies when an existing feature works but could be better in UX, formatting, flow or performance. An MCP / data issue is when the TRES MCP returns wrong data, is missing fields or behaves unexpectedly. A skill that works but has awkward formatting would therefore be an improvement, not a bug report.